**Coding assistant: a typical promptable offering**

A coding assistant is a standard example of a promptable offering on Claude Platform. End customers, meaning the builder's own customers, ask for anything in their own words and receive the code Claude writes. Both sides are open-ended: the instructions going in and the output coming back. Adding a system prompt doesn't make those instructions limited, because people still type their own requests. With Enterprise Frontier Safeguards (EFS), such an assistant can serve only end customers who are eligible for EFS.